A business school lecturer is preparing a class on trade-offs in AI products. A student asks whether a provider can avoid keeping a customer's data and still catch people who abuse the system, or whether one always comes at the cost of the other. The lecturer wants a real offering to discuss.

Anthropic's Enterprise Frontier Safeguards, part of the Claude Platform's controls and safeguards for data, combines the two. It gives eligible customers the privacy of zero data retention, abbreviated ZDR, together with what Anthropic describes as "state-of-the-art safeguards for detecting misuse." The lecturer should keep two qualifiers in the slide. The offering is for eligible customers rather than every account, and "state-of-the-art" is Anthropic's own description of its misuse-detection safeguards.